An operations engineer at a logistics company plans to write a small proxy that slows down repeated sign-in attempts from one address. He hesitates, because he fears that any throttle would also slow the model requests developers make all day.

He doesn't need the proxy. Claude apps gateway, the self-deployed service that signs developers in and relays their Claude Code model requests to an upstream provider, already applies per-IP rate limits on its device-grant endpoints. Those are the endpoints behind the sign-in flow, where a developer types a short code on the `/device` page. He can adjust the limits with the `rate_limits` option of the gateway's configuration. They apply only to sign-in and never to inference, so prompts and completions aren't throttled by them. For the same reason, `rate_limits` is the wrong tool if his goal later becomes capping model usage.